Fatima is a consultant with three clients: one calls Anthropic directly, one goes through AWS and one through Google Cloud. She maintains three separate scripts for saving MCP server tokens and suspects they mostly repeat each other. They do. The examples for Create a Credential, the Managed Agents beta call that stores a credential in a vault, send the same JSON body on the Claude API, Claude Platform on AWS and Google Cloud (Anthropic managed), along with the same three headers:

```bash
-H 'Content-Type: application/json' \
-H 'anthropic-version: 2026-10-21' \
-H 'anthropic-beta: managed-agents-2026-04-01'
```

Only the URL, the authentication and the way the workspace is given differ. The Claude API example uses `api.anthropic.com` with an Anthropic API key as a bearer token. AWS uses a regional hostname, SigV4 signing and the `anthropic-workspace-id` header. Google Cloud uses `claude.googleapis.com`, a `gcloud` access token and a workspace ID in the path.